**Q: One of our engineers built a Claude Code mod that needs `prompt.section`, but its hook is being skipped. Can I unblock that one mod and keep the protection for the rest?**

Yes. Install it through managed settings so that it counts as your organization's own mod. Its hooks then run on the events that the built-in guard passes over for users' mods, including `prompt.section`, and the guard stays loaded for every other mod. The guard is `sec-default@builtin`, the mod that Claude Code loads ahead of user-installed ones. Two cautions apply. The mod turns on for everyone who receives those managed settings. And if you list it in `prependPlugins`, keep `sec-default@builtin` in that list, because leaving it out removes the whole guard.